**Will the Messages API give me a container for my agent to work in?**

*I read that Anthropic hosts a Linux environment and assumed it came with every API call.*

That hosted environment belongs to Claude Managed Agents, the prebuilt agent harness. When you run your own agent loop on the Messages API, the sandbox is something you bring yourself.

Claude Managed Agents offers two sandbox arrangements. One is the Linux container hosted by Anthropic, which is the thing you read about. The other is a self-hosted sandbox. If you want the container supplied, pick Claude Managed Agents with the Anthropic-hosted option. If you would rather host it, either a self-hosted Managed Agents sandbox or your own sandbox beside the Messages API does that.